**Getting a reading list of suspect lines from a repository**

Models with preserved thinking, Claude Haiku 5.5 among them, check each replayed `thinking` block against the conversation that produced it. A team auditing its Claude API harness therefore wants file and line numbers for code that might rewrite sent content: URL re-signing, media caps, conversions through the app's own message types, thinking filters, regex removal of reminder tags, late trimming of tool results, a regenerated opening message, mid-session tool list mutation, message slicing, and clock or environment reads during prompt building. One command lists such leads by cause:

```text
python3 shared/preserved-thinking-migration/prefix_diff.py --scan path/to/repo
```